**What does the Dockerfile look like for making an MCP tunnel image trust our forward proxy?**

It's four lines long. For a Claude Enterprise MCP tunnel behind a TLS-intercepting forward proxy, create `Dockerfile` in the directory that holds `forward-proxy-ca.crt`, the proxy's certificate authority (CA) certificate in PEM format:

```dockerfile
# check=skip=InvalidDefaultArgInFrom
ARG IMAGE
FROM ${IMAGE}
COPY --chmod=644 forward-proxy-ca.crt /etc/ssl/certs/forward-proxy-ca.crt
```

The base image arrives through the `IMAGE` build argument, so one file serves both `tunnel-gateway` and `tunnel-client`. Pass the published image's verified digest reference with `--build-arg IMAGE=` when you build. The last line places the certificate at `/etc/ssl/certs/forward-proxy-ca.crt` with mode 644.